Grace, a freelance event planner, likes the idea of an AI assistant that can send emails for her, but she worries about an out-of-office note reaching a client before she has seen it. For now she lets the assistant write drafts only.

The Model Context Protocol (MCP) accounts for this concern. MCP tools are functions that the model calls and an MCP server runs, and they may require user consent before execution. That step helps ensure that users keep control over actions a model takes.

The word is "may", so Grace shouldn't assume that every tool asks first. Applications can implement user control through mechanisms such as approval dialogs for individual tool executions and permission settings that pre-approve certain safe operations. She should check which of these her AI application offers before letting it use an email tool.